`/wasted-spend` is a command in the Adspirer Marketing Analytics plugin, which Adspirer offers in the Claude marketplace. It gives a read-only review of ad spend that is not converting across the user's connected ad platforms, looking at things such as search terms, keywords, placements and audiences. For each one it proposes a fix.

```
/wasted-spend
```